**How do I include my own function definitions when measuring a Claude prompt in Python?**

Pass them as a `tools` list to `client.messages.count_tokens`, next to `model` and `messages`. These are client tools, and each definition has a `name`, a `description` and an `input_schema`:

```python
import anthropic

client = anthropic.Anthropic()

response = client.messages.count_tokens(
    model="claude-opus-5-6",
    tools=[
        {
            "name": "get_weather",
            "description": "Get the current weather in a given location",
            "input_schema": {
                "type": "object",
                "properties": {
                    "location": {
                        "type": "string",
                        "description": "The city and state, e.g. San Francisco, CA",
                    }
                },
                "required": ["location"],
            },
        }
    ],
    messages=[{"role": "user", "content": "What's the weather like in San Francisco?"}],
)

print(response.json())
```

On `claude-opus-5-6`, this request with one tool and a short question returns `{ "input_tokens": 403 }`. Server tools other than the advisor tool cause an error at this endpoint.